An internal admin panel for a customer-support product lists items fetched from the Claude API, with a button that flips the sort direction. The code remembers the user's position in the list and reuses it after the flip, which is the bug in the design.

On Claude API list endpoints that support sorting, the `order` query parameter sets the direction, either `asc` or `desc`. Position is tracked with the `page` query parameter, an opaque cursor taken from an earlier response, such as its `next_page` field. A cursor is valid only with the `order` under which it was created. One obtained while listing with `order=asc` cannot be used with `order=desc`.

The panel should store the cursor together with its direction and send the same `order` while paging. When the user flips the sort, it drops the cursor and requests the first page without `page`.